**Reading gaps and misses before changing cache settings**

Three observations from Claude API traffic lead to three responses. Strong cache reads mean the setup should be left alone. Misses among batch requests running concurrently also call for nothing, because they are not evidence of a cache breaker. Gaps that run past five minutes between calls with a shared prefix are the case that needs action, through a keep-alive or the 1-hour cache TTL. Should those gaps stretch to several hours, the 1-hour TTL cannot span them.